**Q: I'm new to Claude and stuck with Personal Finance. How do I reach support, and should I send them my account number so they can find the problem?**

On the web, click your initials or name in the lower left corner, then click "Get help." Don't send the account number. You shouldn't share your bank login or full account numbers with anyone, including Support. In Personal Finance, a beta on Pro, Max, and Ultra plans in the US only, you sign in to your bank through Plaid, a network that connects apps to banks, so Claude itself doesn't ask for or see your bank password.